# A self-hosted turn ended although the commit or push failed

Suppose a Claude Code session on a self-hosted runner (public beta for Team and Enterprise plans) was asked to commit and push, git refused, and the turn finished anyway. That outcome is expected, and git's own error message in the session is the place to start: read it and correct whatever it identifies. The turn ends because the prompt to commit and push is issued no more than one time in a turn, regardless of whether the git commands succeed. This is the behavior of the reference Stop hook, `stop-hook-nudge.sh`.